**Q: Are there concrete examples of voice and tone working together in the Brand Voice plugin?**

The voice-constant-tone-flexes reference in Brand Voice, Tribe AI's plugin for Claude Cowork, gives two worked examples. Each combines voice constants (fixed traits of the brand's personality) with tone settings for the context. A cold outreach email activates Confident (lead with a strong value claim), Direct (get to the point in sentence one) and Approachable (don't sound like a robot), with Medium formality, High energy and Low technical depth. An enterprise proposal activates Data-driven (every claim has supporting evidence), Confident (strong positioning without hedging) and Innovative (show a forward-thinking approach), with High formality, Medium energy and High technical depth.